**What survives a crash that left no usable result**

If the Claude Code process crashes before any result arrives, or right after a `/clear` turn, a Claude Agent SDK application can still rebuild the main loop's input and cache token counts. Subagent usage is lost by this route. Output tokens and dollar cost are lost too, since each step's `output_tokens` is only a placeholder. The recoverable numbers come from adding up the `usage` on assistant messages, once per API response. A single-shot call uses every assistant message, while streaming input mode uses just the ones received after the most recent result.